**Q: I run a small shop and have no lawyer at all. Does the legal-builder-hub setup say anything about finding one?**

It does. When you choose the role "non-lawyer without regular attorney access," the `cold-start-interview` skill of the `legal-builder-hub` plugin (anthropics/claude-for-legal) tells Claude to name your professional regulator's referral service as the fastest starting point. That means the state bar in the US, the SRA/Bar Standards Board in England & Wales, the Law Society in Scotland, NI, Ireland, Canada or Australia, or your jurisdiction's equivalent. The message adds that many offer free or low-cost initial consultations. Small businesses like yours are also pointed to local law school clinics and SCORE mentors, while individuals are pointed to legal aid organizations, which cover many practice areas.